**`onFailure: "block"` on HTTP hooks**

`onFailure: "block"` makes a Claude Code HTTP hook block the action when the request fails or returns a non-2xx status. It requires v2.1.295 or later and has no effect on `Stop`, `SubagentStop`, `TaskCompleted`, or `TeammateIdle` hooks. Ordinarily a non-2xx status or connection failure is a non-blocking error, a timeout cancels the hook, and the action goes ahead after a non-blocking error unless the hook's failure blocks it. Events with their own failure contract, such as `WorktreeCreate`, are an exception.